**Q: Am I right that fonts under the SIL Open Font License 1.1 come with no guarantee at all, not even against infringement?**

That's right. The disclaimer in the license, reproduced in the anthropics/skills repository's THIRD_PARTY_NOTICES.md, says the Font Software (the files released under the license) is provided "AS IS", without warranty of any kind, express or implied. It names warranties of merchantability, fitness for a particular purpose and noninfringement of copyright, patent, trademark or other right, and says the list is not exhaustive. The disclaimer also says the Copyright Holder is not liable for any claim, damages or other liability arising from using the Font Software, from being unable to use it, or from other dealings in it.